Claude Platform's tool search tool is the alternative to placing every tool definition in the context window at the start. It suits libraries that have reached hundreds or thousands of tools, and it works on Claude 4.5 and later models. The feature answers two problems that grow with the library under up-front loading. The first is context bloat, where definitions consume tokens before any work begins. The second is declining tool selection accuracy, where the right tool gets picked less reliably.